"No events received" is the webhook error listed in the error-codes reference of the team-chat skill, part of the partner-built Zoom plugin for Claude in anthropics/knowledge-work-plugins. It describes a webhook that gets no events. The reference names three common causes: the endpoint is not reachable publicly, verification is failing, or the event subscription or the app/account is the wrong one.